A warehouse inventory system runs inside an AWS VPC, and its network team connects AWS services to that VPC through private endpoints. The developer adding Claude-written reorder summaries has been asked which service name to put on the request form.

Claude Platform on AWS, the Anthropic-operated service accessed with an AWS account, supports AWS PrivateLink. The team creates an interface VPC endpoint, and it must be in the AWS region of the Claude workspace being used. The endpoint service name has this format:

```text
com.amazonaws.{region}.aws-external-anthropic
```

For a workspace in `us-east-2`, the developer writes:

```text
com.amazonaws.us-east-2.aws-external-anthropic
```

The creation steps themselves are AWS's standard procedure for accessing a service with an interface VPC endpoint. The service name is not the hostname used in the API base URL; that is a separate string.